**Getting a hard task right, then making it cheaper**

A logistics firm wants an assistant that reasons through tangled shipment rerouting problems. The lead developer first needs to learn whether the task is solvable at all, and intends to reduce spending afterward.

For complex tasks where intelligence matters most, Claude Platform's capability-first approach starts with a highly capable model and then optimizes for efficiency. He follows these steps:

1. Implement with Claude Opus 5.6 (`claude-opus-5-6`).
2. Optimize the prompts using the prompting guidance for Claude Opus 5.6.
3. Evaluate whether performance meets the requirements.
4. As the workflow is refined, try a lower effort level or a more efficient model.

Effort is a parameter, supported by several Claude models, that trades intelligence for speed and cost. Once his rerouting prompts work on Claude Opus 5.6, he lowers effort and reruns his evaluation to see whether quality holds.